**`tool_choice` values that some models reject**

`tool_choice` is the Messages API setting whose values `any` and `tool` force Claude to make a tool call; its default is `auto`. As of October 2026, a forced call returns a 400 error on Claude Opus 5.5, Claude Sonnet 5.5, Claude Fable 5.1 and Claude Mythos 5.1. With any of those four models, `tool_choice` should be left on `auto`. This is one of the limits to know when using strict tool use (`strict: true`).